**A yes-or-no test for leaving a Managed Agents stream**

Code that follows a Claude Managed Agents session in Python needs one answer per event: keep listening, or stop. The answer is "stop" in two cases. One is a terminated session. The other is an idle session that is not waiting for anything from the client. Termination arrives as `session.status_terminated`, idleness as `session.status_idle`, and the waiting state shows up as the value `"requires_action"` in `event.stop_reason.type`.

```python
def turn_is_over(event) -> bool:
    if event.type == "session.status_idle":
        return event.stop_reason.type != "requires_action"
    return event.type == "session.status_terminated"
```

Here `event` is an item read from the SDK's beta `client.beta.sessions.events.stream`.